**How Zoom Phone granular scopes are named**

The Zoom plugin for Claude, found at `partner-built/zoom-plugin` in the anthropics/knowledge-work-plugins repository, includes an oauth skill with a reference file, `granular-scopes.md`. That file maps Zoom API endpoints to granular OAuth scopes, the permission strings associated with each endpoint. For the Zoom Phone groups Dial by Name Directory, Emergency Addresses, Emergency Service Locations, External Contacts, Fax and Firmware Update Rules, the scopes take the form `phone:<action>:<resource>:<level>`. Every endpoint in these groups is offered with both an `:admin` and a `:master` level.

External Contacts shows the pattern in full. Listing contacts takes `phone:read:list_external_contacts`, and fetching one contact's details takes `phone:read:external_contact`. Adding, updating and deleting use `phone:write:external_contact`, `phone:update:external_contact` and `phone:delete:external_contact`. Each of the five ends in `:admin` or `:master`, as in `phone:update:external_contact:master`.

Dial by Name Directory is more compact. Its three scopes are `phone:read:directory` for listing users, `phone:write:directory` for adding them and `phone:delete:directory` for deleting them, each in `:admin` and `:master` form. The site-specific endpoints (list users in a directory by site, add users to a directory of a site, delete users from a directory of a site) reuse these same three scopes.

The level suffix is absent in just four cases across the six groups, all of them in Fax. Get extension's fax logs, Download fax file, Send fax and Upload fax file each list an unsuffixed scope alongside their `:admin` and `:master` versions. No directory, emergency, contact or firmware endpoint has an unsuffixed scope.